Tomasz, who trains new support engineers, wants a short example of how an outage conversation unfolds, and he needs to know whether the one he found really happened. It is `test-fixtures/corpus/threads/INC-2027.md` in Anthropic's GitHub repository anthropics/oncall-kit, an unmaintained reference implementation for putting Claude in an incident channel.

The thread is made up. It belongs to the repository's test-fixture corpus of fictional incident threads, and its title says so:

```
# INC-2027 — 2026-06-18 (FICTIONAL — test fixture)
```

He can walk trainees through it in order. First, `alerts-bot` reports `runner-capacity` firing on gpu-pool. An engineer, Priya Shah, notes crash-looping agents and diagnoses "driver 535 vs toolkit expecting 550 — mismatch." She pins the driver version in the pool config, and at +63m marks it resolved, adding that she is "not sure if pattern or fluke." Tomasz presents it as an invented example.